**Is improving an eval score only prompt work?**

Rewording the system prompt is one way to move a Claude app's eval result, but several others exist. A developer can revise the descriptions of the app's tools, rewrite a skill or instruction file that the agent reads, switch models, adjust `effort`, `thinking` or `max_tokens`, or alter the code of the agent loop and harness. Any one of these can be the sole focus, or all can be in play at once. These options are the levers that `/claude-api hillclimb`, the workflow for iterating against a fixed eval, asks the user to pick from before the loop begins.